Raw audio handling is marked as optional in the Zoom plugin's session-join example for the Zoom Video SDK on Linux. Mixed audio reaches the `BotDelegate` class as an `AudioRawData*` through `onMixedAudioRawDataReceived`. One-way audio comes with an `IZoomVideoSDKUser*` as well, through `onOneWayAudioRawDataReceived`. Share audio gets nothing beyond an empty body in the example, under the name `onShareAudioRawDataReceived`.

```cpp
virtual void onMixedAudioRawDataReceived(AudioRawData* data_) override;
virtual void onOneWayAudioRawDataReceived(AudioRawData* data_,
                                         IZoomVideoSDKUser* pUser) override;
virtual void onShareAudioRawDataReceived(AudioRawData*) override {}
```